The introductory lesson of Claude Academy's AI Capabilities and Limitations course includes two reflection questions. The first refers to the learner's list of AI tasks: which felt "safe" to hand to AI, which felt risky, and whether the learner can articulate why yet. The second asks for one AI behavior, good or bad, that the learner noticed but couldn't explain at the time.